*Asked during a code review:* Reviewer wants to know how the string `claude-sonnet-5-5` in our config relates to versions. Which doc do I link?

**Answer:** Link "Model IDs and versioning" in the Claude Platform docs:

https://platform.claude.com/docs/en/about-claude/models/model-ids-and-versions

That page explains how model IDs, aliases, and pinned snapshots work, which is the naming and versioning background your reviewer is after.

A model ID is the string that identifies a model on a platform, and it can vary by platform. Claude Sonnet 5.5 is `claude-sonnet-5-5` on the Claude API, Microsoft Foundry, Claude Platform on AWS, and Claude Models on Google Cloud (both Google managed and Anthropic managed). It is `anthropic.claude-sonnet-5-5` on Amazon Bedrock and `global.anthropic.claude-sonnet-5-5` on Amazon Bedrock (bedrock-runtime).